Sticky notes are how a developer of a hiking-trail condition reporter remembers which login her terminal was using before admin chores. The `ant` CLI can show it directly: `ant profile list` prints every profile and puts an asterisk beside the active one.

She needs that name because the admin sign-in for a Claude Console organization, `ant auth login --profile admin --admin`, makes `admin` the active profile for her other shells as well. So she checks first and restores afterward:

```bash
ant profile list              # before the sign-in: note the asterisk
ant profile activate default  # after the admin work, if default was active
```

If another profile had the asterisk, its name replaces `default`. Switching does not remove anything: the `admin` profile's credential remains on disk. When she won't need it for her next admin session, `ant auth logout --profile admin` revokes its tokens and deletes it.